Setup tokens are the shortest-lived credentials of a Claude Enterprise MCP tunnel, with a lifetime of 1 or 7 days. Such a token authorizes the setup component of the tunnel stack to add, view, and revoke the tunnel's certificate authorities (CAs). Its usefulness ends with setup: an Owner (Owner or Primary Owner) revokes it afterward, and the running install continues without needing it.